**A stream that opens with the fallback model's name**

On a later turn of a Claude API conversation that fell back, `message_start` can name the fallback model because the request was routed there ahead of the stream opening. The next turn might be different, since the originally requested model may run again whenever the routing doesn't apply. Code therefore needs to accept both outcomes. This best-effort behavior is sticky routing, which belongs to server-side fallback, a beta feature that retries refusals on another model.